`instructions` is an optional field on a `memory_store` resource in a Claude Managed Agents session. It supplies guidance about that memory store (a persistent collection of text documents, in public beta) for this particular session, on top of the `name` and `description` the store already has. The value can be up to 4,096 characters long. Here is a Python resource entry that uses it:

```python
{
    "type": "memory_store",
    "memory_store_id": store.id,
    "instructions": "User preferences and project context. Check before starting any task.",
}
```